Couriers for a parcel company snap a doorstep photo at each drop-off, and Claude confirms that a package is visible. The question is coarse, yet the app uploads every photo at the phone's full size. After the move from Claude Opus 4.5 to Claude Opus 5.6, token use per photo climbs sharply.

High-resolution image support on Claude Opus 5.6 is automatic. Its limits are 2,576 pixels on the long edge and 4,784 visual tokens, up from 1,568 pixels and 1,568 visual tokens on Claude Opus 4.6, 4.5 and 4.1. A full-resolution image can therefore use about three times as many tokens as it did on those models.

Downsample any image whose extra detail isn't needed. The parcel company can shrink doorstep photos before sending them, and keep full resolution for the occasional check that depends on fine detail, such as a small shipping label.